Three fixed sets of instructions power a ski resort's messaging bot: about 300 tokens for lift hours, about 900 for lesson bookings and about 5,000 for trail conditions. The developer marked all three with `cache_control`, the setting that asks for a prompt to be cached, yet on Claude Haiku 4.5 only the longest one was ever cached.

That model's minimum cacheable prompt length is 4,096 tokens, so the two shorter sets fell below it. Claude Haiku 5.5 lowers the minimum to 512 tokens. Any prompt between those two figures that sets `cache_control` is cached on the newer model.

For the resort, the lesson-booking prompt starts being cached after the upgrade with no code change, because `cache_control` is already in place. The lift-hours prompt still isn't cached as long as it counts under 512 tokens.